**Q: Issue IDs show up constantly in my Claude Code output and I'd love to click them. Can I commit a setting to the repo so the whole team gets links?**

Claude Code has a setting for the links, but it can't go in the repo's project file. `footerLinksRegexes` makes issue or review IDs in output into clickable links below the input box. Its scope is user or managed, which rules out `.claude/settings.json` and `.claude/settings.local.json`.

For yourself, add it to `~/.claude/settings.json`. For a team, either each person sets it in their own user file, or your organization includes `footerLinksRegexes` in the managed settings it deploys.